For a smart-thermostat assistant, the developer stored the device maker's client secret safely and let a sandbox script exchange it for an access token whenever one was needed. The script can read that token in full.

Vaults in Claude Managed Agents (beta) shield the secret they store, but not what the secret buys. When code in the sandbox uses a stored secret to fetch a third-party token, the token returns unredacted. There are two better arrangements. The developer's application can perform the exchange itself and save the resulting token in the vault, then pass the vault's ID in `vault_ids` when creating the session or deployment. Alternatively, the application can keep the key and make the thermostat call on its own side. An agent needs no vault credential for an API when your application holds the key and runs the call.